**The priority list for a short measuring budget**

The priority list orders spending in a measured Claude API latency search when what remains after the final re-run reserve cannot hold the whole plan:

1. Single-request, log and count routes, caching first.
2. The quick first pass over model configurations.
3. The first full pass of those still in.
4. Their later passes.
5. Changes measured alone on the eval, by expected saving.
6. The combinations, meaning sets of changes switched on together.

Spending stops at the point where the budget runs out.